**Q: What does the claude-for-legal AI impact assessment ask about errors and bias?**

A: The `aia-generation` skill in the AI Governance plugin of Anthropic's claude-for-legal repository covers this in the "Accuracy and failure" part of its intake, which has three lines of questioning. Claude asks for the AI system's known or estimated error rate and what testing has been done. It then asks what happens when the AI is wrong, specifically whether the error is surfaced, logged and corrected. Finally, it asks whether bias testing has been done and, if so, against which demographic groups. These answers are collected conversationally before the assessment is written.